The brand-guidelines skill comes with the Document Skills plugin in the Claude marketplace. Its listing says that it "Applies Anthropic's official brand colors and typography to any sort of artifact that may benefit from having Anthropic's look-and-feel." The brand in question is Anthropic's own, and the two elements that this sentence names are colors and typography.